Three friends run different businesses: a mobile dog groomer working alone, a roofer whose office manager can pitch in, and a furniture store owner with an employee on marketing. They want to know how often each should post.

The social-content-engine skill in Anthropic's Small Business plugin gives a workable starting cadence for each business shape. A solo owner with no marketing help, like the groomer, starts at 2 posts a week and 1 email a month. An owner plus an office manager, like the roofer, starts at 3–4 posts a week and 1 email every two weeks. A business that has someone on marketing, like the furniture store, starts at 5 posts a week with a weekly email. The skill's aim is a cadence the owner can actually sustain and hold.